**Compliance API session transcripts: two beta releases**

The Compliance API gained session transcripts for Claude Enterprise organizations in two steps, both in beta. August 3, 2026, brought Cowork sessions started on claude.ai web or mobile, under `/v1/compliance/apps/sessions/remote`. August 11, 2026, added Cowork and Claude Code sessions running on users' machines, under `/v1/compliance/apps/sessions/local`. Each works with the existing Compliance Access Key and the `read:compliance_user_data` scope. The session endpoints left beta for Cowork and Claude Code sessions on August 26, 2026.